A product manager named Gareth opens his developer's test report for a Claude prompt and sees a column of numbers beside the answers: several 9s, one 10, a 4 and a 2. He asks whether the 4 counts as a failure.

Those numbers come from the grader, the stage of a prompt evaluation workflow that scores each of Claude's responses for quality, typically on a 1-10 scale. On that scale:

- 10 is a perfect answer with no room for improvement.
- 4 is adequate but definitely has room for improvement.
- Lower scores indicate poor responses.

Gareth can therefore read the 4 as an adequate answer that should be better, and the 2 as a poor response. The 10 marks an answer with nothing left to improve.